**Q: I don't see an API key anywhere in the code where the tool search notebook creates its Claude client. Am I supposed to paste mine in there?**

No, the key stays out of the code. The Claude Cookbook recipe "Tool search with embeddings" stores it in a `.env` file, a plain file of environment variables, containing this line:

```
ANTHROPIC_API_KEY=your_key_here
```

The notebook then calls `load_dotenv()` from the python-dotenv package to load that file, and creates the client with the Anthropic Python SDK:

```python
import anthropic
from dotenv import load_dotenv

load_dotenv()
claude_client = anthropic.Anthropic()
```

`anthropic.Anthropic()` is called with no arguments because it reads the API key from the environment. Replace `your_key_here` with your own key.